A product lead for a homework-help app asked for answers within five seconds. The engineer came back with a list of Claude API configurations ranked by speed alone. The lead couldn't tell which ones still tutored well, what they cost, or whether any ranking would survive a rerun.

Each configuration in a Claude API latency comparison is described by four things:

- seconds, the measured wait
- quality, as checked on the project's eval (its quality test set)
- cost per task
- the number of runs behind the figures

Where a target was given, each result also says whether it meets that target. Here every entry states whether it comes in within five seconds. With those details next to each other, the lead can spot a quick configuration that lost quality, one that costs more per task, or one that rests on a single, merely indicative run.